Read AI, the AI meeting notetaker listed in the Claude marketplace, includes nine folder tools among the 15 tools that its listing names. They are:

```
get_folder
list_folders
list_folder_items
create_folder
update_folder
delete_folder
share_folder
add_folder_items
remove_folder_items
```

Six of these names refer to folders themselves, while the three ending in `_items` refer to folder items.